**Q: Can Claude Desktop on 3P send logs and metrics to our own OpenTelemetry collector? Many of our developers run Code sessions in WSL or over SSH.**

Yes. Put the collector's address in `otlpEndpoint` ("OTLP endpoint", string, since version 1.2581.0), the key that tells Claude Desktop on 3P (third-party deployments) where OpenTelemetry logs and metrics are sent. Leaving it blank disables the export.

Code sessions on an SSH host or in WSL send to the same collector. Their telemetry includes `process.owner`, which is the OS login name on the computer that runs the app, and `enduser.id` unless `endUserAttribution` is off. An SSH host has to be able to reach the address, and SSH sessions send nothing to a loopback address.